**My plan was to generate one MCP tool per API endpoint so the agent has complete coverage. More tools means better results, right?**

Anthropic advises against that. In its April 22, 2026 guidance on Model Context Protocol (MCP) servers, it says fewer, well-described tools consistently outperform exhaustive API mirrors. Instead of wrapping an API one-to-one, group tools around intent, meaning the task the agent wants done, so it can finish in a couple of calls rather than stitching many primitives together. Anthropic's example is that a single `create_issue_from_thread` tool beats `get_thread` + `parse_messages` + `create_issue` + `link_attachment`.